**Q: I thought Claude on my iPhone had full control of Reminders. Can I have it make a brand-new list called "Garden" and rename my old ones?**

Not quite. Claude in the iOS app cannot create or edit reminder lists themselves. It works only with items inside lists that already exist, so "Garden" has to exist in Reminders before Claude can put anything in it.

At the item level it does a lot. After you grant Reminders access, which Claude requests if needed, it can create new reminders, add items to existing lists, set due dates, priorities and notes, and manage recurring reminders for regular tasks. Requests like "Add milk and eggs to my grocery list" or "Remind me to call the dentist tomorrow at 2 PM" are typical. This is supported on all Claude plans.